**Q: I'm new to protocol writing and trying Anthropic's clinical-trial-protocol skill. How many "who can join" rules will it draft, and what do they cover?**

Those rules are called inclusion criteria. Step 2 of the clinical-trial-protocol skill, in the anthropics/healthcare GitHub repository, tells Claude to write 10-15 of them, numbered and detailed, in Section 5.1 of the protocol. They cover diagnosis and disease, age, performance status, organ function and laboratory values, prior treatment, life expectancy (if applicable), contraception, pregnancy testing, tissue or biomarker requirements (if applicable), and consent and compliance. Claude then adds 3-5 criteria specific to the disease and intervention being studied. The skill's README says its output is a preliminary protocol only and does not constitute FDA or IRB determination or approval.